**`GET /protocol` on Claude apps gateway**

`GET /protocol` returns the protocol reference of a running Claude apps gateway. It describes the endpoints that the gateway exposes to Claude Code clients: SSO sign-in, inference, managed settings delivery, model discovery, and telemetry. Any deployed gateway serves it:

```bash
curl https://claude-gateway.internal.example.com/protocol
```

Breaking changes to the protocol are announced in advance, but indefinite backwards compatibility isn't guaranteed.